Suppose a sales team shortens proposal turnaround from 5 days to 2 hours using AI. Reporting that figure by itself is unlikely to move anyone, in Anthropic's view, because numbers on their own rarely inspire action. The story behind the metric should be told as well. Anthropic uses this hypothetical case in its Enterprise AI Transformation Guide to recommend creating narratives around quantified results.